"The block is bound to a different conversation" is the key sentence in the Claude Messages API's preserved-thinking 400, seen on models such as Claude Fable 5.2 when a replayed thinking block no longer matches the history before it. The message opens with the failing block's path, calls its `signature` invalid, and proposes two ways out: delete the block, or switch the mismatch behavior to `drop_block` (a field that needs the beta header `thinking-binding-controls-2026-08-01`).

```text
messages.7.content.0: Invalid `signature` in `thinking` block. The block is bound to a different conversation. Remove the block, or set `thinking.block_binding.prefix_mismatch_behavior` to "drop_block".
```